At a school's IT desk, Kwame is scripting routine chores on a file manager. Some steps need a context menu, others open a file with two quick presses, and a few use the wheel button. He wants to know which actions match and where each one lands.

The computer toolset in the Claude beta Messages API separates these by button. `left_click`, `right_click` and `middle_click` click the left, right or middle mouse button. `double_click` double-clicks the left button. Their input types are `BetaComputerLeftClickInput`, `BetaComputerRightClickInput`, `BetaComputerMiddleClickInput` and `BetaComputerDoubleClickInput`.

All four follow one placement rule. The action happens at the specified (x, y) pixel coordinate, or at the current cursor position if `coordinate` is omitted. Kwame's handler therefore treats a click without `coordinate` as valid and applies it wherever the cursor already is.